A warehouse company runs an inventory agent that talks to an MCP server protected by OAuth. No employee is behind these calls, since the agent works on its own. The developer was about to create a dummy user account and keep its secret somewhere.

Workload authorization grants suit this case. They are a Claude Managed Agents feature that falls under vaults, the stores of per-user credentials for third-party services. A grant is short-lived and signed, and it lets an agent call an OAuth-protected MCP server as itself. There is no secret for you to store.

The phrase "as itself" is what matches the warehouse. Per-user credentials represent a particular person, while the inventory agent needs to present its own identity to the MCP server. Using a grant, the developer can skip both the dummy account and the stored secret.